If a single credential can both read and delete through Claude's Compliance API, anyone who obtains it can permanently remove user data. To keep a leaked read credential from doing that, a Claude Enterprise workflow that performs both kinds of operation should split them. Create one Compliance Access Key for reading and a second Compliance Access Key that carries `delete:compliance_user_data`.